**Q: Concrete examples, please. What are Claude Code dynamic workflows good for?**

A dynamic workflow is a Claude-written JavaScript script that runs many subagents at once in the background, and four kinds of job fit it well:

- An audit or bug sweep that covers a whole codebase.
- A large migration, such as one that touches 500 files.
- A research question whose sources need cross-checking against each other.
- A hard plan that is worth drafting from several independent angles before you commit to one.

For the research case, Claude Code already bundles a workflow, `/deep-research`, which requires the WebSearch tool to be available. If you're on the Pro plan, dynamic workflows have to be turned on from the Dynamic workflows row in `/config`.